Developers who reach Claude through Amazon Bedrock, Claude Platform on AWS, or Claude Models on Google Cloud (Anthropic managed) can use Anthropic's managed agent harness without moving to the Claude API. They should expect certain features, and certain aspects of how sessions behave, to be different from the Claude API version. The harness in question is Claude Managed Agents, and it is a beta on each of those platforms, just as it is on the Claude API.